**Q: Browsing the anthropics/claude-code repo. Where's the code for the telemetry mod, and where is `$.telemetry` typed?**

Look in `mods/telemetry`. The file `hooks/register.ts` is the hooks module, where the behaviour of Claude Code's `telemetry` mod lives. The file `types/index.d.ts` is the contract of the noun, meaning the `telemetry` member of `$`. It is the one declaration of `$.telemetry`, and three kinds of code all read it: the mod's own hooks, another mod that calls the noun, and a test that answers it. For the shape of `$.telemetry`, open `types/index.d.ts`; for how its events are handled, open `hooks/register.ts`.